Claude Managed Agents for Amazon Bedrock has an endpoint, a client, a setup process, and permission policy defaults of its own. Two descriptions of the Messages API on `bedrock-mantle` do not apply to it: the list of features unsupported on that endpoint, and the table of Messages API regions and endpoint types. Claude Managed Agents has its own set of AWS regions and its own list of what is unavailable on Amazon Bedrock.